**From process start to first tool call: a timeline**

Follow one TypeScript worker in a self-hosted Claude Managed Agents environment through its life.

```typescript
import Anthropic from "@anthropic-ai/sdk";
import { EnvironmentWorker } from "@anthropic-ai/sdk/helpers/beta/environments";

const environmentKey = process.env.ANTHROPIC_ENVIRONMENT_KEY!;
const environmentId = process.env.ANTHROPIC_ENVIRONMENT_ID!;
const client = new Anthropic({ authToken: environmentKey });
const ctrl = new AbortController();
process.once("SIGTERM", () => ctrl.abort());
process.once("SIGINT", () => ctrl.abort());

await new EnvironmentWorker({
  client,
  environmentId,
  environmentKey,
  workdir: "/workspace",
  signal: ctrl.signal
}).run();
```

**Before launch.** The machine has to provide Node.js 22 or later, `unzip` and `tar` somewhere on `PATH`, and a shell at exactly `/bin/bash`. A bash binary installed elsewhere does not count, because the helpers never search `PATH` for it. Python and Go workers share the `/bin/bash` requirement but unpack archives with their standard libraries.

**Launch.** The client authenticates with the environment key, passed as `authToken`. One `AbortController` is wired to both termination signals, and its `signal` goes to the worker.

**Polling.** `.run()` is the always-on loop. It long-polls Anthropic's work queue and continues until cancelled.

**A session arrives.** Skills attached to the agent are downloaded ahead of any tool call. With this `workdir`, each one ends up in `/workspace/skills/<name>/`. The helper responsible is `AgentToolContext`, which handles the download when given `client` and `session_id`. The SDK sets the executable bit on those files, as the `ant` CLI does; only a hand-written downloader leaves permissions to you.

**Tool calls.** Nothing in this file customizes tools, so the worker executes the built-in toolset, which is its default.

**Shutdown.** SIGTERM or SIGINT aborts the controller, which cancels the loop.